# Troubleshooting: benign coding requests end in `stop_reason: "refusal"` on Claude Fable 5.1

**Symptom.** An ordinary programming request to Claude Fable 5.1 through the Claude API is blocked, and the response carries `stop_reason: "refusal"`.

**Background.** Claude Fable 5.1 runs safety classifiers. A false positive is a harmless request that those classifiers block. They produce fewer false positives than the classifiers on Claude Fable 5 did at launch, and looking for vulnerabilities in source code is allowed. False positives have not disappeared, though, and three situations raise their likelihood. Check each one against the failing request.

**Check 1: Does the prompt ask whether code compiles?** Compile-check wording is one of the triggers. Replace "Does this program compile without errors?" with "Are there any bugs in this program?"

**Check 2: Is the code in a lesser-known language?** Uncommon programming languages make a block more likely. Supply context that explains what the language is and how it works. One way to do so is to give the model access to the language's documentation.

**Check 3: Does any tool return base64?** Look through the tool output that reached the model's context. A tool that places base64-encoded data there can set off a false positive. The recommended fix is to remove such tools.

| What you find | What to change |
|---|---|
| A question about compiling without errors | Ask about bugs instead |
| A little-known language | Add context about the language, such as its documentation |
| Base64 data returned into context | Remove the tool that returns it |